Every event coming back from Claude gets dumped to the page in a prototype astronomy explainer for a planetarium, and visitors see clutter where they should see a description of Saturn's rings. The developer needs a way to print only the words.

With the Anthropic PHP SDK (v0.5.0+), response text sits in one specific combination. The event is a `RawContentBlockDeltaEvent`, meaning an update to a block of content, and its `delta` property is a `TextDelta`. Two `instanceof` tests select exactly those:

```php
use Anthropic\Messages\RawContentBlockDeltaEvent;
use Anthropic\Messages\TextDelta;

$stream = $client->messages->createStream(
    model: 'claude-opus-5-6',
    maxTokens: 64000,
    messages: [['role' => 'user', 'content' => "Describe Saturn's rings"]],
);

foreach ($stream as $event) {
    if ($event instanceof RawContentBlockDeltaEvent && $event->delta instanceof TextDelta) {
        echo $event->delta->text;
    }
}
```

The second test matters because deltas come in other types too, such as `InputJSONDelta` for tool input.